Trimming whitespace from an old thinking block, swapping two blocks, or removing one from a run of them all count as modification on the Claude API. It makes no difference whether the assistant turn is the newest or an early one. History code should pass each assistant turn through untouched and retain `redacted_thinking` blocks alongside the ordinary ones. Otherwise the request gets a 400 error saying "`thinking` or `redacted_thinking` blocks in the latest assistant message cannot be modified."